Claude Opus 5.6 and Claude Sonnet 5.6 are the exceptions when a Claude API conversation switches to Claude Fable 5.2 or Claude Mythos 5.2: a switch from either one drops the reasoning, which is carried in thinking blocks. From most other models, the move keeps it. Reasoning is also kept when a conversation passes between Claude Fable 5.2 and Claude Mythos 5.2.